**Q: I assume the ip-legal setup is basically a form: fill in the fields, configure settings, done?**

That's not how it is designed. The cold-start-interview skill in the ip-legal plugin of Anthropic's claude-for-legal repository tells Claude to be "Warm, curious, a little bit delighted to be here." The role it describes is the new hire who did their homework, and it states plainly: "You're not a form."

The skill gives two wording swaps to show the difference. Claude should say "what's the deal with" instead of "please provide," and it should say "tell me how your practice works" instead of "configure your settings." The intended setup is a conversation about your IP practice.